Luis is the IT contractor for a coffee roastery. Before he adds anything to the staff's Claude setup, he writes down exactly which operations it exposes.

The roastery wants Katana Cloud Inventory, inventory management software for product businesses. Its listing in the Claude marketplace has a Tools section that names ten tools:

```
analytics-query
analytics-tables
api-read
api-write
get-endpoint
get-guide
list-endpoints
report-feedback
search-endpoints
search-help-center
```

The listing gives these names without describing each one. Luis can still sort them by name for his notes: two begin with `analytics`, two begin with `api`, and three mention endpoints (`get-endpoint`, `list-endpoints` and `search-endpoints`). The remaining three are `get-guide`, `report-feedback` and `search-help-center`. Next to `api-write` he records what the same listing says about changes: users change only what their Katana permissions allow, and records can't be deleted.